An engineering manager at a fitness booking service keeps finding out too late that code went out without tracking. His developers commit many times a day, and he cannot review each change for missing events himself.

The Product Tracking Skills plugin, in the Claude plugin marketplace, includes a background tracking watchdog agent alongside its seven slash-command skills. According to the plugin's listing, the watchdog monitors commits and flags gaps in telemetry coverage automatically, where telemetry is the usage data that the product reports. Its purpose is to keep analytics in sync with the product. When a gap comes from a feature that has shipped or changed, his team can run /product-tracking-instrument-new-feature to update the tracking plan.